Small shops that are new to commerce typically have just one employee, and that is where an assistant acting as "a co-founder" is especially valuable, according to Shopify's Andrew McNamara. He relayed that merchants had said the assistant "feels like a lifeline for small businesses" and helps them "come out on top." Anthropic's case study on Shopify records these remarks about Sidekick, the AI-enabled commerce assistant Shopify built with Claude.